How the Model Context Protocol (MCP) project is organized, how it makes decisions and how people contribute were all formally defined in a single proposal created on 2025-07-08. That same document brought in a process for handling protocol changes, called the Specification Enhancement Proposal (SEP) process, alongside a hierarchy with clear roles and responsibilities. The document is SEP-932, "Model Context Protocol Governance". Because it is preserved as accepted, anything changed after its finalization is absent from it.